**Q: We've got an AWS spend commitment. If we use Claude Platform on AWS, does it show up on the AWS bill and count toward that commitment?**

Yes on both points. Anthropic states that Claude Platform on AWS, its option for accessing the full Claude Platform through AWS, is billed by AWS and counts against the customer's AWS commitment. Anthropic summarizes this as "One AWS invoice." The integration extends past billing: Claude Platform on AWS also integrates natively with AWS for IAM (Identity and Access Management, the AWS system for controlling who can access what) and for auditing. Identity, auditing, and invoicing for Claude Platform on AWS therefore all go through AWS.